PgBouncer 1.26 or later, running in transaction mode, can make self-hosted Claude Managed Agents releases 0.18.0 and earlier stall. When a rollback returns your deployment to one of those releases behind such a PgBouncer version, leave transaction mode. This change is made outside the old release's configuration files.